**Calling an API from a Claude Managed Agent without exposing the key to the sandbox**

An agent may need to call an external API that requires a key. Claude Managed Agents can support that call while code in the sandbox sees just a placeholder. The placeholder is swapped for the true key at egress, when the request goes out. To get this behavior, store the key in a vault as a credential of the `environment_variable` kind.